So that a user can review a CLAUDE.md edit before it is made, each proposal names the target file, presents the added text as a diff or quoted block, and briefly says how future sessions benefit. One example addition is a Quick Start section:

````diff
+ ## Quick Start
+
+ ```bash
+ npm install
+ npm run dev  # Start development server on port 3000
+ ```
````

Edits follow only after approval, through the Edit tool, with the file's existing structure kept intact. These instructions belong to the claude-md-improver skill of the CLAUDE.md Management plugin in anthropics/claude-plugins-official.